Two Java services at an insurance firm need to hand claim-summary chores to an agent. One project builds with Gradle, the other with Maven, and the developer is unsure what coordinates to put in each build file.

Both pull in the same library, the Anthropic Java SDK, which is the SDK to install before using Claude Managed Agents (beta) from Java. Its group ID is `com.anthropic` and its artifact ID is `anthropic-java`. The Gradle project adds one line:

```kotlin
implementation("com.anthropic:anthropic-java:3.27.0")
```

The Maven project declares the same three values as separate elements:

```xml
<dependency>
    <groupId>com.anthropic</groupId>
    <artifactId>anthropic-java</artifactId>
    <version>3.27.0</version>
</dependency>
```

Gradle joins group, artifact and version with colons, while Maven splits them into tags. In both files the version shown is 3.27.0, so the two services end up on an identical SDK release.